Zoom WebSockets are the server-side, low-latency event pattern in the partner-built Zoom plugin's guide "Retrieve Meeting Details and Subscribe to Events". The guide gives them low latency, account-level scope and medium setup complexity, and says they are best for real-time dashboards with no exposed endpoint. For low-latency monitoring it chains the skills `zoom-rest-api` → `zoom-websockets`: step one gets the meeting, and step two filters the WebSocket events.